An organization on a Claude Enterprise plan that would prefer to keep inbound ports closed can still attach a Model Context Protocol (MCP) server from its private network as a custom connector. In place of a firewall allowlist for Anthropic's IP addresses, it uses an MCP tunnel. Access comes through a request to the Anthropic account team, and tunnels aren't offered to organizations that are HIPAA-ready.